**`poll_event` in `UserPromptSubmit` hook input**

`poll_event` is the value of `source` to look for in a `UserPromptSubmit` hook's input when the hook blocks code output. The problem arises in Code Mode, the experimental Claude Code feature in which Claude writes JavaScript that makes tool calls, on versions earlier than v2.1.328. To let the output through while staying on your version, change the hook so that it doesn't block when `source` is `poll_event`.